**The monthly recap and Claude's legacy memory**

The monthly recap in Claude is tied to the memory setting for users of the legacy memory experience, the older memory-from-chats feature that a small number of Team and Enterprise organizations still have. When such a user turns memory off, the monthly recap is hidden too. The memory toggle that has this effect is in Settings > Your Claude, or in Settings > Capabilities in the older Settings layout.